The `/model/global.anthropic.claude-opus-5-6/invoke` path on Amazon Bedrock's `bedrock-runtime` host names the Claude model for a cURL call, and its `global.` prefix picks the global endpoint (dynamic routing). Because the model ID is in the URL path, the JSON body holds `anthropic_version`, `max_tokens`, and `messages`. The three AWS credential variables must already be set.

```bash
curl https://bedrock-runtime.us-west-2.amazonaws.com/model/global.anthropic.claude-opus-5-6/invoke \
  --aws-sigv4 "aws:amz:us-west-2:bedrock" \
  -u "$AWS_ACCESS_KEY_ID:$AWS_SECRET_ACCESS_KEY" \
  -H "x-amz-security-token: $AWS_SESSION_TOKEN" \
  -H "content-type: application/json" \
  -d '{
    "anthropic_version": "bedrock-2023-05-31",
    "max_tokens": 1024,
    "messages": [{"role": "user", "content": "Hello, world"}]
  }'
```